To handle a reply from Claude through the OpenAI SDK, an application usually needs the text, any tool calls, the speaker's role, the position of the choice and the reason generation finished. Anthropic's OpenAI compatibility layer for the Claude API supports all five in full. Inside each `choices[]` entry, the text is `message.content`, tool calls are `message.tool_calls`, the role is `message.role`, the position is `index` and the reason is `finish_reason`. With the OpenAI Python SDK, printing the text looks like this:

```python
import os

from openai import OpenAI

client = OpenAI(
    api_key=os.environ.get("ANTHROPIC_API_KEY"),
    base_url="https://api.anthropic.com/v1/",
)

response = client.chat.completions.create(
    model="claude-opus-5-6",
    messages=[{"role": "user", "content": "Who are you?"}],
)

print(response.choices[0].message.content)
```